Midway through a conversation with Claude, an engineering manager realizes she wants a recap of her team's Slack activity at the start of every week. Her message box shows no "Chat" or "Cowork" options, and she would rather not leave the conversation.

That message box means she has the new Claude experience, which combines chat and Cowork and lets her create a scheduled task from any conversation:

1. She describes the task and how often it should run: "Every Monday at 9 AM, summarize last week's messages in my team's Slack channels."
2. She answers any questions Claude asks about the schedule or the task.
3. She reviews the task name, schedule, and instructions that Claude proposes, then clicks "Schedule."

Scheduled tasks are available on all paid plans: Pro, Max, Ultra, Team, and Enterprise.